After a dependency upgrade, a travel company's booking assistant starts crashing with `ClassCastException`. The stack trace points into a shared logging library that another team compiled months ago and that records why Claude's beta messages stopped.

The cause fits a change in Anthropic Java SDK 3.27.0, released 2026-12-22. In that version, `stop_details` in the beta types became a union, meaning one type that can hold several kinds of stop detail, and `stopDetails()` on beta messages began returning `BetaStopDetails`. A library that was built against an earlier version and reads `stopDetails()` on a beta message can throw `ClassCastException`.

The fix has two parts. The engineer rebuilds the logging library against 3.27.0, and he updates the code so that it checks the type of the stop detail before reading a refusal's fields.